An application for zero data retention (ZDR) is not yet a reason for a platform built on Claude to give ZDR to its end customer. Where Anthropic has said that end customers apply for ZDR from the Verification Portal enrollment link, the platform still has a check to make before granting it. The value to look for is `active`, on the end customer's data retention exemption.